**Intercompany agreement gaps in the entity-compliance audit**

The intercompany agreement check in the health audit of the entity-compliance skill (corporate-legal plugin, Anthropic's claude-for-legal repository) depends on the practice profile stored at `~/.claude/plugins/config/claude-for-legal/corporate-legal/CLAUDE.md`. If that profile marks intercompany agreements as partial or no, the audit flags which relationships between entities likely need agreements. The examples the skill gives are parent-subsidiary services, IP licenses and loans.